Saved links go stale when a file gets rebuilt on a schedule: your link to the quarterly pricing deck may already be two versions old. You can ask for the current one in Slack with `@Claude find the latest pricing deck and post where it lives.` Claude Tag then searches the docs connected to that channel, which means the source holding the deck, for example Google Drive, has to be connected.